On a Kanban board where moving a ticket to "in progress" starts an agent, a user can drag over another ticket before the first one is finished. Both tasks then proceed simultaneously, each in its own container. This works because Claude Managed Agents supports parallel sessions: every ticket gets its own session, the product's term for one agent run.